The back end of an alt-text generator for photo archives has always called the Claude API with a credential tied to its lead engineer. The company now wants archives to pay for their own usage, and the engineer assumes the existing credential will do.

It won't. Under Linked billing, a beta feature of Claude Platform OAuth, only the app's operator service account can bill linked customers. This is a non-human account in the developer's Claude organization, and the back end sends customers' Claude API requests as that account.

The migration is to send each archive's requests as the operator service account, name the archive's user profile (the record that represents that customer) in the `anthropic-user-profile-id` header, and mark the requests that the archive pays for. A customer's own OAuth access token also counts as that account, but it can bill only that customer.